A buy-side analyst reviewing a cash flow forecast almost misses a loss because its small minus sign is easy to overlook, and several rows are cluttered with "$0". He asks how these two cases should look in a finished model.

In Anthropic's financial-services repository, the dcf-model skill tells Claude how to display them in the discounted cash flow (DCF) models it builds in Excel, following the xlsx skill's standards. Negative numbers appear in parentheses and not with a minus sign. Zeros appear as "-", and this is done through number formatting.

```
Negative numbers: (#,##0)
Zeros as a dash:  $#,##0;($#,##0);-
```

The second format has three parts separated by semicolons. It shows positive amounts as currency, wraps negative amounts in parentheses, and displays a dash for every zero.